Rakuten is a Japanese technology company with over 70 businesses spanning e-commerce, travel, fintech, digital content and communications. It has thousands of developers serving millions of customers. According to Anthropic's customer case study on the company, Rakuten's engineering teams use Claude Code, Anthropic's AI coding tool, to automate coding tasks and shorten the time it takes new features to reach the market.